**I'm modeling Claude Tag config as simple overrides: whatever a channel sets replaces the workspace value. Does that hold for every setting?**

Not as a general rule. In Claude Tag (Claude in Slack), settings live at three levels: the organization's Slack defaults in claude.ai, each workspace, and each channel. Every setting has its own values, limits, and inheritance rule.

Two settings show the difference. A channel can turn Claude on even when its workspace keeps Claude off. A channel's instructions, however, add to the workspace's instructions instead of replacing them.

The Claude Tag API (beta, Claude Enterprise only) returns `enabled`, `instructions`, `model`, `environment_id`, `guest_policy`, and `reply_mode` under `settings`. Look up the rule for each one individually. A channel's `settings` object holds only what that channel stores, not what it inherits.